Health data restrictions on Enterprise Frontier Safeguards (EFS, in beta) take two forms. First, an organization that has HIPAA readiness turned on can't get EFS. Second, accepting the terms gives EFS access only to organizations that don't process protected health information (PHI). This PHI limit holds on Claude Platform, on Claude Platform on AWS, and on Claude Models on Google Cloud (Anthropic managed). A Business Associate Agreement (BAA) with Anthropic makes no difference to it.